**Q: Which tools does the BambooHR listing give Claude for working with goals?**

The BambooHR listing in the Claude marketplace includes these goal tools:

```
create-goal
close-goal
delete-goal
create-goal-comment
delete-goal-comment
get-alignable-goal-options
get-goal-aggregate
get-goals-aggregate-v1_2
get-goals-filters-v1_2
```

Going by their names, the first three create, close and delete goals, the next two add and remove goal comments, and the four that begin with `get-` retrieve goal information. Two of the names end in the version suffix `v1_2`, written with an underscore. The listing's description says that Claude can create or update goals and milestones in BambooHR.